# Briefing: dependencies and provenance of the cwc-makers plugin

**Subject.** cwc-makers is a Claude Code plugin from Anthropic that onboards the M5Stack Cardputer-Adv used in the Code-with-Claude Makers kit. It depends on an upstream GitHub repository, `moremas/build-with-claude`, which its `/maker-setup` command fetches.

**What the user supplies.** The prerequisite on the host machine is Python 3.10+. Having git installed is optional, since `/maker-setup` switches to a curl+tar download when it finds git absent.

**What arrives without user effort.** Two tools are handled by the project, each in a different way. The onboarding scripts install `esptool` automatically the first time they run. `pyserial` is vendored in the upstream repository, which means a copy is included there.

| Item | How it is provided |
|---|---|
| Python 3.10+ | Required on the host |
| git | Optional, with curl+tar as the fallback |
| `esptool` | Auto-installed on first run |
| `pyserial` | Vendored in `moremas/build-with-claude` |

**Where the skills come from.** The content of the plugin's skills is itself vendored from `moremas/build-with-claude`. The stated purpose is to give Claude the domain knowledge in context without having to symlink anything into `~/.claude/skills/`.

**Licensing.** Apache-2.0 applies on both sides. It is the license of the cwc-makers plugin, and it is also the license of the upstream repository that supplies the vendored skill content.